**What agent view does**

Agent view, part of the Claude Code CLI (command-line interface), brings three activities onto one screen. A user can run several Claude Code sessions in parallel, send sessions to the background, and see which of them need the user's attention. Anthropic states the aim as making it easier to run multiple sessions at once without losing track of them. The feature was announced on May 11, 2026, as a research preview.